Problem difficulty separated two outcomes when Anthropic compared a solo model with delegation on BrowseComp, a browsing-agent benchmark. With the full and harder set, Claude Fable 5 working alone was 22% to 30% cheaper at the accuracy of the delegated configuration measured on that set. With 10 selected problems it reliably solved, working alone was about twice as expensive: $11.99 USD per run on average, versus $6.45 USD (measurement band about 20%) for Fable 5 directing one Claude Sonnet 5 worker. On the Claude Platform, that delegating architecture is the orchestrator strategy.